**Q: The Enterprise Frontier Safeguards card in the portal says "View". A colleague at another company saw "Apply". What's the difference, and should I submit an application?**

No new application is needed. On the Enterprise Frontier Safeguards (EFS) card in Anthropic's Verification Portal, **View** means your company has already applied, so what remains is waiting for the decision. **Apply**, which your colleague saw, means the company still needs to apply.

The application exists because EFS, in beta on Claude Platform, is available only to eligible organizations, and one that Anthropic hasn't approved must apply first. If you can't sign in to the portal, or nothing explains why you lack access, ask your Anthropic account team or contact support.